**Firewall rules for Cowork under HIPAA?**

*Question:* Hosts and ports, please. We're on Claude Enterprise with a proxy.

To run Cowork (local mode), meaning Cowork as a local session in Claude Desktop, under the HIPAA configuration, allow the Anthropic hosts listed in the Claude Desktop network access requirements through both your proxy and your firewall. Claude Desktop connects to them over HTTPS on port 443. The HIPAA setup depends on three of those hosts:

```
claude.ai
api.anthropic.com
downloads.claude.ai
```

All three are needed. They are only part of the full list, though, so allow every host in the network access requirements and not just these.